Before adding the beta Anthropic provider to a project, check which Terraform release is installed and what the repository tracks. An installation older than 1.11 should be upgraded, as write-only secrets won't be available without Terraform 1.11 or above. As for version control, one generated file belongs in the commit rather than in an ignore list, namely `.terraform.lock.hcl`.